Seeing a feature marked GA for Amazon Bedrock is not enough for a developer who calls Claude Mythos 5.2 or Claude Fable 5.2 there. Bedrock exposes both models through one endpoint only, and the page for that endpoint names what is missing from it. One topic is handled elsewhere: for automatic caching, Anthropic's platform availability table applies. For everything else, the endpoint whose page needs reading is `bedrock-runtime`.